A (10, 6) figure at dpi 150, a base font size of 11, bold axis titles at 14, axis labels at 11, tick labels and legend at 10, and figure titles at 16 make up one matplotlib style preset. It is applied after importing matplotlib.pyplot, matplotlib.ticker, seaborn, pandas and numpy:

```python
plt.style.use('seaborn-v0_8-whitegrid')
plt.rcParams.update({
    'figure.figsize': (10, 6),
    'figure.dpi': 150,
    'font.size': 11,
    'axes.titlesize': 14,
    'axes.titleweight': 'bold',
    'axes.labelsize': 11,
    'xtick.labelsize': 10,
    'ytick.labelsize': 10,
    'legend.fontsize': 10,
    'figure.titlesize': 16,
})
```

This "Professional style setup" belongs to the data-visualization skill in the Data Analyst plugin of Anthropic's anthropics/knowledge-work-plugins repository.